**Blocking `rm` commands while keeping the shell**

An agent built with the Claude Agent SDK may need shell access but should not run commands of the form `rm *`. A deny rule with a pattern handles this: `Bash` stays usable, and matching calls are refused whichever permission mode is active, even `bypassPermissions`. The protection has a gap, because only commands that match the pattern as written are caught. A call to `/bin/rm` passes the rule and goes on to the permission mode with the other unmatched `Bash` calls. The rule is `Bash(rm *)`, placed in `disallowed_tools` (Python) or `disallowedTools` (TypeScript).